Rule R1, "Output structure", is the first of eight rules in the science reference of the `k12-lesson-differentiation` skill in anthropics/k12-teacher-skills. It requires Claude to produce 1 integrated teacher-facing lesson plan plus 3 pure student-ready worksheets. Two alternatives are forbidden: 3 separate per-level lesson plans, and 3 documents that each mix teacher notes with student tasks.